**anthropics/commerce-agents**

The GitHub repository anthropics/commerce-agents is the public reference for commerce agents on Claude. It holds two agents, a shopping agent and a merchant agent, and each one runs on three paths: the Messages API, the Claude Agent SDK and Managed Agents. Alongside them sit four vertical examples and a Claude Code plugin called commerce-builder. The repository's CLAUDE.md file is addressed to agents that work in the repo, and it counts users of the commerce-builder plugin among them.